`none`, `client_secret_basic` and `client_secret_post` are the three values of `refresh.token_endpoint_auth.type` on an `mcp_oauth` vault credential in Claude Managed Agents (beta). The field says how the call that refreshes the access token is authenticated. With `none` the client is public, `client_secret_basic` means HTTP Basic authentication using the client secret, and `client_secret_post` places the client secret in the POST body. A Python example of the last one:

```python
"token_endpoint_auth": {"type": "client_secret_post", "client_secret": "abc123..."}
```